Priority Tier burndown, the rate at which usage draws down a committed TPM (tokens per minute) on the Claude API, is faster for US-only inference. Every token consumed with `inference_geo: "us"` counts as 1.1 tokens against the commitment. This mirrors the 1.1x price multiplier that US-only inference carries on Claude 4.6 and later models, and it is consistent with how other pricing multipliers, such as prompt caching, affect burndown rates.